Catching errors early and adding automation without adding risk both depend on clean, monitored data, because an AI system can be no more reliable than its data. On that reasoning, the first step in MVB Bank's AI work was a rebuild of the bank's cloud and data infrastructure. The person who started there was Joel Hawks, MVB's SVP of AI, Automation, and Data, according to Anthropic's case study.